Traffic from Bing to Lucía's recipe blog fell last week, and she cannot tell whether one popular page slipped, a particular search term dried up, or something went wrong on a single day.

The part of the Bing Webmaster Tools by Markifact plugin suited to this is `bing-webmaster`, which works in Bing Webmaster Tools through Markifact. The plugin's listing in the Claude marketplace says to use it for Bing search performance by query, page or day, and those three views match Lucía's three guesses. The same component is also meant for crawl stats, Bing keyword research, URL and sitemap submission, and blocking or unblocking URLs. If her review points to a page she wants to submit or unblock, that work falls to `bing-webmaster` too, and the listing says every change waits for her approval.